Writing a lightweight client by hand for a library catalogue kiosk, Grace sends the protocol version and her client's abilities once at startup, then leaves them off later messages. She assumed that the server would remember them.

In version `2026-07-28` of the Model Context Protocol (MCP), that information travels with each request, including `tools/call`, in the `_meta` field of `params`:

```json
"_meta": {
  "io.modelcontextprotocol/protocolVersion": "2026-07-28",
  "io.modelcontextprotocol/clientInfo": {
    "name": "example-client",
    "version": "1.0.0"
  },
  "io.modelcontextprotocol/clientCapabilities": {
    "elicitation": {}
  }
}
```

Every MCP request must include `io.modelcontextprotocol/protocolVersion` and `io.modelcontextprotocol/clientCapabilities`. The client's identity, in `io.modelcontextprotocol/clientInfo`, is something clients should include unless configured not to. Repeating the fields lets the server identify the client without relying on connection state, so Grace attaches the block to every request her kiosk sends.